**Why a competitor comparison needs slides and a spreadsheet**

Sales reps use a competitive comparison in two situations: presenting, and answering a prospect's question about a single feature. Slides serve the first, and a spreadsheet that can be filtered serves the second. When prompting Claude Cowork to compare your product with a competitor's, ask by name for a PowerPoint deck to present and an Excel workbook containing the feature-by-feature matrix to filter. Specifying the pair covers both situations in one request.